To avoid the provider's safety check where a Claude apps gateway serves the settings, an administrator of a third-party (3P) deployment had to give up Auto mode. From Claude Desktop v6.28899.2, dated 2026-11-19, sessions in that setup used the provider's check. Putting `inferenceGatewayAutoModeServerChecks` into `gateway.yaml` was no way around it, because the gateway then failed to start. The setting that avoided the check, by turning Auto mode off, was `autoModeEnabled` set to `false` in every policy.